**Q: I assumed a plugin hook always has to be a script. Is that so when designing one with create-cowork-plugin?**

That is mistaken. Anthropic's create-cowork-plugin skill describes two kinds of hook, and in Phase 3 it has Claude ask which one you want: prompt-based, meaning LLM-driven, or command-based, meaning a deterministic script. Hooks make something happen automatically on certain events, so Claude asks two further design questions. One is which events to use, with PreToolUse, PostToolUse, Stop and SessionStart given as examples in a list that is not exhaustive. The other is what the hook should do: validate, block, modify or add context.